A developer maintaining a .NET service asks Claude to build it in a Claude Code cloud session, and the .NET SDK isn't there. This puzzles her, because she assumed that any ecosystem whose package registry is reachable would have its toolchain ready.

Network access and installation are separate matters. The default allowlist names domains that sessions can reach. A toolchain outside the pre-installed set, such as the .NET SDK, is not installed even when its package registry is on that allowlist.

The fix is a setup script, which she configures on the cloud environment and which runs before Claude starts working. She puts the SDK's install commands there. Asking Claude to install packages mid-session also works, but those installs don't carry over to other sessions.

Cloud sessions require a Pro, Max, Ultra, or Team plan, or an Enterprise seat that includes Claude Code.